Inspecting failures is the step that Anthropic's May 13, 2026 guide "Best practices for computer and browser use with Claude" advises when a Claude 4.6 family or Opus 4.7 model still acts unpredictably after the standard click fixes have been tried. Developers should log the full transcripts and overlay the predicted clicks on the source screenshots. Doing so shows what the model is actually seeing and deciding.